A bookstore's stock-check function returns a Python dictionary, and Olu, the shop's part-time developer, needs to hand it back to Claude after Claude requested the lookup. He is not sure what shape the Claude API expects.

The answer goes back as a tool result block, a small dictionary with four keys. For a call that succeeded it looks like this:

```python
tool_result_block = {
    "type": "tool_result",
    "tool_use_id": tool_request.id,
    "content": json.dumps(tool_output),
    "is_error": False
}
```

`type` marks it as a tool result. `tool_use_id` is the `id` of Claude's tool use block (here `tool_request`), which ties the answer to the request. `content` holds the function's return value, `tool_output`, serialized with `json.dumps`. `is_error` is `False` because the lookup worked. Olu sends the block to Claude inside a user message.